Prefill, the practice of ending a request with your own assistant text, returns a 400 error on Claude Sonnet 5.6, and four of its conversational uses have prompt-based substitutes:

- **Unwanted refusals:** give clear instructions in the user message, which is usually enough.
- **Context reminders:** place them in the user turn.
- **Continuations:** send a user message such as "Your previous response was interrupted and ended with `[previous_response]`. Continue from where you left off."
- **Preambles:** ask for a direct answer in the system prompt.